**"SCIM sync" in Claude Enterprise**

"SCIM sync" is a control in the Groups section of Organization settings in a Claude Enterprise organization. It is used by organizations that bring groups in from an identity provider (IdP), such as Okta or Entra ID, through SCIM directory sync. Clicking it forces a sync immediately, so the organization doesn't wait for the next scheduled one. This matters because a member added to or removed from an IdP group gains or loses that group's custom role on the next sync.